Stopping the checks and disabling the feature on the server are two different steps for risk detection, which reviews agents in self-hosted Claude Managed Agents. The server-level step is a change in the settings file. If all you need is for the checks to stop, the console handles it: on the **Risk detection** page, click **More actions**, then **Turn off risk detection**.